A freelance bookkeeper named Priyanka likes to know what an add-on can do before she installs it. She is thinking about using Claude to arrange a checkup and wants to see the exact actions involved. The Zocdoc listing in the Claude marketplace answers with a list of tools, the named actions that the plugin makes available to Claude. There are three:

- `bookAppointment`
- `findCare`
- `searchProviderByName`

These sit alongside the plugin's stated purpose, which is to let a user find in-network doctors who accept new patients, compare ratings from real patients, see open appointments, and book without leaving the chat. Priyanka now knows the full published tool list for the Zocdoc plugin: `findCare`, `searchProviderByName` and `bookAppointment`. If it suits her, the listing's "Add to Claude" link is where she begins.